Changing the configuration or the system prompt of the "Self-hosted sandbox demo" agent in anthropics/claude-quickstarts results in a new version of the same agent. A developer opens `agents/sandbox-demo.md` and edits the frontmatter, where settings such as `name`, `description` and `model` live, or the system-prompt text that follows it. An edit to either one is enough. The new version is published by rerunning the `ant` CLI command that set up the agent in the first place, `ant apply`:

```sh
ant apply .
```